Whether a finding is there, when it applies and whom it concerns are three separate questions about a statement in a clinical note. The ConText/ShARe model treats them as independent axes, and Anthropic's clinical-note-extract skill, from the experimental Claude for Healthcare plugin, adopts that model for findings. The first question is answered by `presence` (present/absent/possible), the second by `temporality` (current/historical/hypothetical) and the third by `experiencer` (patient/family_member/other).